`claude_code_remote_control_enabled` and `claude_code_remote_control_default_enabled` are two distinct update types in the Claude Compliance API. The first records a change to an organization's Claude Code remote control setting. The second records a change to the remote control auto-enable default. Either can appear in the `updates` array of a `ClaudeOrganizationSettingsUpdated` activity returned by `GET /v1/compliance/activities`, with optional `current_value` and `previous_value` fields that are boolean or null.

```json
{
  "type": "claude_code_remote_control_default_enabled",
  "current_value": true,
  "previous_value": null
}
```